**What Claude Code's privacy mod reads, tool by tool**

Claude Code's privacy mod stops the signed-in account's email address from being sent as a client's identity. Its usual test refuses a call whose text holds both the address and a word that declares who is calling, such as `User-Agent` or `mailto=`. The text that is read depends on the tool.

| Tool | What is read | Special rule |
| --- | --- | --- |
| Bash, PowerShell, Monitor | The whole input, plus the text of each script that `command` names outside a git or gh command | A line that only touches files has no scripts read |
| Other tools named in the `shellTools` option | The whole input, plus each script named anywhere in it | Up to `MOST_NAMED_TOOLS` names |
| Write, Edit, NotebookEdit | What is being written, not the path | An Edit is refused only when `new_string` meets the test and `old_string` doesn't |
| WebFetch | `url` | The address alone is enough |
| `mcp__*` | The whole input, keys included | `sec.gov` and `browse-edgar` don't count if the tool's full name includes `mail`, `message`, `draft` or `event` |

Three of these rules come with a reason. An Edit that carries over a line the file already holds adds nothing, so it passes. WebFetch needs no second word because the URL is itself what goes out. The exception for `mcp__*` tools exists because a link in a message isn't a request to the site.

One further case passes: the call that a settings `mcp_tool` hook makes itself.